**Finding out where debate arguments fell short**

To move from knowing that an answer was weak to knowing how to repair it, a person can continue the conversation with Claude once practice ends. The request covers each weak point in turn: the reason for the weakness, the faulty assumption, the attack a skilled debater would have made, and a better answer the person could have given. This follow-up prompt is a weakness analysis of the practice session.